**Lazy question: can the Claude API figure out where the prompt cache marker goes so my Ruby code doesn't have to?**

Yes. In the Anthropic Ruby SDK, `messages.create` accepts `cache_control:` as a top-level argument, next to `model:` and `messages:`. Passed there, the marker is auto-placed on the last cacheable block, so you don't select a block yourself:

```ruby
message = client.messages.create(
  model: :"claude-opus-5-6",
  max_tokens: 16000,
  cache_control: { type: "ephemeral" },
  system_: [{ type: "text", text: long_system_prompt }],
  messages: [{ role: "user", content: "List the open questions" }]
)
```

The manual alternative is to put `cache_control` inside a particular block, such as the last text block of `system_:`. Either way, `message.usage.cache_creation_input_tokens` and `message.usage.cache_read_input_tokens` let you verify cache hits.